**Backlog MCP Server**

Backlog MCP Server is a plugin listed in the Claude marketplace. It connects Claude to Backlog, a platform made by Nulab. With the plugin, users can manage five kinds of Backlog content directly from their conversations with Claude: projects, issues, comments, wikis and version-control activity. The work on that content happens inside the conversation itself, through the link that the plugin provides between Claude and Backlog.